The head of communications at a consumer electronics company has three documents due this quarter. Her writers need direction on what to produce, the campaign team wants recommendations, and the leadership group expects a report that compares headphones with laptops.

The marketplace listing for Bluefish, a Claude plugin with the tagline "Agentic Marketing for the Fortune 500", says its data can feed all three kinds of document. The plugin shows why a brand's visibility, favorability and accuracy moved, which sources drove the change and where competitors are gaining. The listing says that signal can then be used in Claude to build content briefs, campaign recommendations and executive reports.

The listing also names three ways to benchmark that work: by channel, product line or audience. Her headphones-versus-laptops comparison is a benchmark by product line, while the campaign team could ask for one by channel or by audience.